**Q: Session events in Managed Agents, TypeScript: list or stream? What's the difference in endpoint and type?**

Both methods read the events of a beta Managed Agents session in the Anthropic TypeScript SDK, both use GET, and both take `sessionID` first. They differ in path and return type.

```ts
// GET /v1/sessions/{session_id}/events
client.beta.sessions.events.list(sessionID, { ...params })

// GET /v1/sessions/{session_id}/events/stream
client.beta.sessions.events.stream(sessionID, { ...params })
```

`list` returns `BetaManagedAgentsSessionEventsPageCursor`, a cursor page of session events. `stream` adds `/stream` to the end of the path and returns `BetaManagedAgentsStreamSessionEvents`. Choose `list` when you want the events as a paginated listing, and choose `stream` when you want them as a stream.